**I'd like a "context remaining" gauge in my Claude API app. Do I have to approximate tokens from character counts?**

You don't need to, because the Claude API gives you two sources of numbers. Before sending a request, call the token counting API to get an estimate of its size. After sending, read the `usage` field, which every response includes and which reports what the request actually consumed. The estimate lets you check a request ahead of time, and `usage` gives your gauge the real figure. If you use prompt caching, the input count in `usage` is split across `input_tokens`, `cache_read_input_tokens` and `cache_creation_input_tokens`, and all three count toward the window.